**Recipe: a command-line PDF summarizer in Go**

Suppose a small tool takes a file path and prints Claude's summary of that PDF. With the Anthropic Go SDK, the work has three steps: read the file, encode it, and wrap it in a document block next to a text instruction.

```go
pdfBytes, err := os.ReadFile(os.Args[1])
if err != nil {
    log.Fatal(err)
}
b64 := base64.StdEncoding.EncodeToString(pdfBytes)

client := anthropic.NewClient()
response, err := client.Messages.New(context.Background(), anthropic.MessageNewParams{
    Model:     "claude-opus-5-6",
    MaxTokens: 16000,
    Messages: []anthropic.MessageParam{
        anthropic.NewUserMessage(
            anthropic.NewDocumentBlock(anthropic.Base64PDFSourceParam{Data: b64}),
            anthropic.NewTextBlock("Summarize this document"),
        ),
    },
})
if err != nil {
    log.Fatal(err)
}
for _, block := range response.Content {
    switch variant := block.AsAny().(type) {
    case anthropic.TextBlock:
        fmt.Println(variant.Text)
    }
}
```

The value given to `Data` is the base64 string produced by `base64.StdEncoding.EncodeToString`, not the raw bytes from disk. It goes inside `anthropic.Base64PDFSourceParam`, the struct that describes a PDF carried in the request itself.

Notice what the struct literal omits. Neither `MediaType` nor `Type` is written, because both fields are filled in automatically.

The tool can grow without a new constructor, since `anthropic.NewDocumentBlock` is generic and takes any document source type. To let users pass a link instead of a path, swap the argument for the URL struct. To let them pass a text file, use the plain-text struct:

```go
anthropic.NewDocumentBlock(anthropic.URLPDFSourceParam{URL: "https://..."})
anthropic.NewDocumentBlock(anthropic.PlainTextSourceParam{Data: "..."})
```

The field name changes with the struct: a linked PDF uses `URL`, while the base64 PDF and the plain-text document both use `Data`.